While working in a third-party app displayed inside his Claude conversation, a school club treasurer named Oren has two questions. Some wording in the app looks out of date, and he wonders who wrote it. He also hopes to buy something and pay right there in the chat.

The app is an interactive connector, a Claude connector that shows a live interface within the conversation. Third-party interactive connectors are provided by the connector's developer, who is responsible for the content shown, so the outdated wording is that developer's responsibility.

The payment won't work in the chat. Purchases through a connector's in-chat views aren't supported in Claude, so Oren has to complete any purchase somewhere other than the connector's in-chat view.